An operations analyst runs an agent that tunes a warehouse staffing schedule over many rounds. Round thirty must compare exact headcounts and shift times against every earlier attempt. To keep token use down, she considers letting the agent periodically boil its history down to a recap.

For this job that is a poor choice. SDK-based automatic context compaction, set through `compaction_control` in the Anthropic Python SDK (0.74.1 or later), has the model write a summary once a token threshold is exceeded, then clears the history and continues from the summary alone. Some details are compressed or omitted.

The Claude Cookbook tutorial dated November 24, 2025 says to avoid compaction for highly iterative refinement, meaning tasks where each step critically depends on exact details from all previous steps. Compaction suits modular tasks, where each phase builds on summaries instead of raw details.